`anthropics/claude-plugins-official` is the source for Claude Code's official plugin marketplace, a catalog that Claude Code installs plugins from. In a session, you add it like this:

```text
/plugin marketplace add anthropics/claude-plugins-official
```

The address `marketplace.anthropic.com` is not accepted as a source. Supplying it fails with `Invalid marketplace source format` or `That isn't a marketplace source`.